**Q: I've always treated our Console Admin API key as a members-and-workspaces thing. Does it do anything outside the Admin API?**

It does quite a bit more, all within the Claude Console organization where it was created. Three examples:

- **Rate Limits API:** read the organization's rate limits and set workspace limits.
- **Claude Code Analytics API:** report on Claude Code productivity.
- **IP allowlist:** read it, through endpoints that are in beta.

Because a Console Admin API key has no scopes to choose, any program holding it can call these. Calling Claude, for example to send a message, remains outside what it can do.